**The 10-minute request timeout in Claude Code**

Ten minutes, or 600000 milliseconds, is Claude Code's default request timeout, the period an attempt gets for its response headers to arrive. Slow networks and proxies are reasons to raise it, which is done through the `API_TIMEOUT_MS` environment variable. If the connection deadline passes with no response from the API, the error that Claude Code displays is `Request timed out`.